**Embedded or proxied sign-in pages and Claude apps gateway**

Opening the Claude apps gateway verification link directly in the browser is the remedy when an embedded or proxied copy of the sign-in page won't go through. Such a page submits its form as a cross-site POST, which cross-site request forgery (CSRF) protection blocks, so the refusal is the expected outcome. You can recognize this case by the text the browser displays: "This request came from another site and was blocked".